**Fields of `tool_use` in an Inference hooks frame**

`tool_use` is the content block type for a tool call in the requests that Inference hooks send to a Claude Enterprise organization's AI security server. Its `id` is the identifier that the matching tool result references, `tool_name` is the tool's name, and `input` holds the arguments the model passed. A fourth field, `tool_info`, is an object saying who runs or provides the tool. It is present only on a tool call frame, the request sent before tool calls run. Elsewhere it is left out, and it is never `null`.